Compute, upstream API quota and egress bandwidth are the three things at risk when an MCP server on the StreamableHTTP transport is hosted without authentication. Anything on the internet can reach such a server, so outside traffic can occupy its compute, use up the quota of the APIs that its tools call, and consume outbound bandwidth through large `callServerTool` payloads. This list of three comes from `abuse-protection.md`, a reference file of the `build-mcp-app` skill in Anthropic's `mcp-server-dev` plugin.